**Credential audit: what each secret lets a script do**

Use this audit on any Claude Managed Agents deployment (beta, header `managed-agents-2026-04-01`) that has async tools, where the agent makes tool calls from scripts. The governing rule is that a script can act with every credential that its calls can use. List each secret near the session and ask whether a tool call can reach it.

**Developer API key or Claude API access token**
- Exposure: a script whose calls can use one is able to confirm its own call.
- Action: never give either to the agent.

**AWS or Google Cloud credentials of a self-hosted worker**
- Exposure: the same self-confirmation, for a script whose calls can use them.
- Action: run tool calls in a place from which neither these credentials nor the cloud metadata server can be reached.

**Any credential that the API accepts for `user.custom_tool_result`**
- Exposure: in any environment, a script with a call that can use it can send a custom tool's result itself.
- Action: stop treating custom tool results as proof of approval.

**The worker's credential in a self-hosted sandbox**
- Exposure: any code that can use it can send a custom tool's result too.
- Action: the same as above, since the result cannot show that a person said yes.

**Reading the findings.** The entries fall into two groups. The first two defeat a confirmation, the step in which you allow a held call to start. The last two forge a custom tool's result, which undermines any design that takes "approved" in a result as permission for a risky step.